Words in a tool result don't keep a call open in the Claude Messages API. This block says that work has begun, but it has no `status`, so the API treats it as the call's final result:

```json
{
  "type": "tool_result",
  "tool_use_id": "<id of the tool_use block>",
  "content": "Job started, more to follow."
}
```

Any follow-up result for that call has to be removed from the request. An async call needs a running result, `status: "running"`, as its first answer. A follow-up to the block above fails with the 400 ``unexpected `tool_use_id` found in `tool_result` blocks``.